A technical lead at a podcast studio has to pick an operating system for a tool that captures unprocessed sound and pictures from Zoom calls. One engineer favors a Linux server, another a phone app, and a third a browser page.

The Raw Recording guide in the Zoom plugin, a partner-built Claude plugin in Anthropic's knowledge-work-plugins repository, ranks these options. Raw recording means capturing audio and video frames straight from the Zoom SDK. The guide gives Linux, Windows and macOS the support level "Primary". It gives iOS and Android only "Light" support. On all five of those platforms, the work is done through the Zoom Meeting SDK or the Zoom Video SDK. Web has no native support at all. By the guide's ranking, the Linux server sits in the best-supported tier, the phone app has lighter support, and the browser page has no native route.